An agent has been working since morning when a colleague rewrites a release-notes skill and pushes the change at noon. For the rest of that session the push is not picked up. Claude Managed Agents, a beta product, looks for skills in a mounted GitHub repository exactly once, at the moment the session starts, and ignores commits pushed while it runs. The remedy is to start another cloud sandbox session with the same `github_repository` resource, so that the root `.claude/skills` directory is scanned again from the state checked out at that time.